`ant --version` prints the installed version of `ant`, the Claude Platform CLI. The check matters for administrators of a Claude Console organization, because a sign-in with the `org:admin` scope (the scope for managing the whole organization) needs the latest release of the tool.

```bash
ant --version
```

Compare the output with the newest entry on the CLI's GitHub releases page at github.com/anthropics/anthropic-cli/releases. If your copy is older, install the latest version before signing in.